**Q: I wrote a plugin for Claude Desktop and its `.mcp.json` looks totally fine in my editor, yet none of its connectors show up anymore. Any idea what I broke?**

Check whether the file starts with a byte-order mark, an invisible marker at the very beginning of a text file. Claude Desktop v18.35363.2 (2026-12-04) changed plugins to load no connectors from a file, such as `.mcp.json`, that starts with one.

Open the plugin's page in Claude Desktop: if this is the cause, the page names the file and says how to fix it. One exception was part of the change. Plugins that an organization provisions in third-party deployments, where Claude Desktop is deployed with a third-party provider, were excluded from the rule.